**Does every CRM request to Claude Tag have to go in the account's channel?**

I was told account channels are the only place @Claude handles CRM questions. That seems awkward for anything covering the whole pipeline.

**Answer:** That's too narrow. The account's channel is where you ask Claude Tag about that account or one of its deals. Three other requests can be sent in your team's sales channel: a pipeline digest posted on a schedule (set up as a routine, meaning a scheduled task), a query about which deals are stuck at a stage, and a brief before a call. The condition is that the sales channel has the same CRM connection as the account's channel.